Jonas has everything he needs to check a billing page against the design system, but it is scattered: a screenshot on the desktop, a pull request diff in Downloads, the tokens file somewhere else. He had planned to paste each item into a chat one at a time.

Claude Cowork handles a design drift review through a working folder. Jonas drags the production screenshots, the PR diffs under review, the tokens file and the component inventory into one folder on his machine, then gives Claude access to it in the Claude desktop app. His folder might begin like this:

```
Design-QA / Sprint-42
  prod-settings-billing.png
  pr-4821-billing-panel.diff
  tokens.json
```

Claude reads from that folder and writes the drift report, the list of places where the UI departs from the system, back to the same folder.